The connection is plainly listed in claude.ai, but the installer on a sports league's server insists that it doesn't exist. The developer is linking the league's fixtures database to Claude, and the log shows a 404 with `Tunnel not found`.

For an MCP tunnel in Claude Enterprise, the next step is to compare the tunnel ID in the install with the ID on the tunnel's page, which an Owner opens from **Organization settings > Tunnels**. If the IDs differ, correct yours and run setup again. If they match, the setup token belongs to another tunnel, so run setup with a new token.

A 404 with any other message has different fixes. Use images that passed release verification, and check that any forward proxy passes the `anthropic-beta` header.